`/is-this-a-problem`, the fast triage command in Anthropic's product-legal plugin, is the first thing the cold-start-interview skill suggests running after setup. The suggestion is to use a product manager's question that the user has already answered. Comparing the plugin's reply with that earlier call shows whether the answer matches how the user calibrated the issue. Alternatively, the user can describe their current workload and let Claude pick a task.